**Q: Is there a way to make the Claude Security action scan pull requests from forks anyway?**

There is an input for it:

```yaml
          dangerously_scan_external_branches: true
```

It lets the action go on for every pull request branch that is in another repository, where the job would otherwise fail by default. The Claude Security plugin's CI guide does not encourage this setting and says to use it only if a person with write access trusts the submitter. The risk is that an outside author could steer the scan to run the branch's code and spend your model credential. The guide prefers another route: the person with write access reads the change, then opens a pull request from a branch of your own repository.